**How can I see who's been creating and deleting agents in our organization?**

*I'd like an audit trail of agents on the API platform. Is there an event feed for that?*

Yes. The Compliance API activity feed at `GET /v1/compliance/activities` lists activities for your tenant, and its `activity_types[]` query parameter narrows the list by type. Four values cover the agent itself on the API platform: `platform_agent_created`, `platform_agent_updated`, `platform_agent_archived` and `platform_agent_deleted`. Archiving and deleting are separate events, so ask for both if you want every agent that was retired.

```
GET /v1/compliance/activities?activity_types[]=platform_agent_archived&activity_types[]=platform_agent_deleted
```

You can't combine `activity_types[]` with `exclude_activity_types[]` in one request. Results are paginated, and a page may be shorter than `limit`, so continue until `has_more` is `false`.